**Two command hook examples: quick regex and external scanner**

The plugin-dev hook migration guide for Claude Code plugins shows scripts for two further cases where command hooks (hooks that run a script) are worth keeping. The very fast check matches the Bash command against a regex and exits 0 for safe commands:

```bash
if [[ "$command" =~ ^(ls|pwd|echo)$ ]]; then
  exit 0  # Safe commands
fi
```

The external tool example runs a scanner on the file and, on a nonzero exit status, prints the result to stderr and exits 2:

```bash
scan_result=$(security-scanner "$file_path")

if [ "$?" -ne 0 ]; then
  echo "Security scan failed: $scan_result" >&2
  exit 2
fi
```